**Does the PDF Viewer plugin send me through some hosted connector, or does it run on my laptop?**

It runs on your laptop. The PDF Viewer plugin, `pdf-viewer` in Anthropic's knowledge-work-plugins GitHub repository, relies on a local MCP server instead of a remote connector. MCP stands for Model Context Protocol, and the server is the program behind the plugin's PDF viewing and annotation. That PDF server is launched on your own machine through `npx`. When you use one of the plugin's commands, for example `/pdf-viewer:open` to bring up a document in the interactive viewer, the server involved is the one on your computer.